**A plugin installed halfway through a session**

When a user installs a plugin mid-session, Claude needs a tool that the first request never declared. What to do depends on the platform. One option writes the tool's definition into a system message, inside a `tool_addition` block, and needs the `inline-tools-2026-09-15` beta header. A platform without that header calls for the other option: append the tool last in `tools`, deferred with `defer_loading: true` so that it isn't a change, and name it to Claude under the beta header `mid-conversation-tool-changes-2026-07-01`.